**Worked example: reviewing a draft close checklist against the house style**

Suppose a skill in Anthropic's small-business plugin drafts a page that tracks a close process. A reviewer compares it with `shared/artifact-style.md`, the plugin's common style file, and finds four things to examine.

**The markup.** The draft uses the file's "checklist with progress" component, intended for a close process or an onboarding step list:

```html
<div class="checklist">
  <p class="checklist-progress">3 of 9 done</p>
  <label><input type="checkbox" checked disabled> Bank feed reconciled</label>
  <label><input type="checkbox" disabled> Payroll posted</label>
</div>
```

The shape passes. The `checklist-progress` paragraph comes first inside the `checklist` div, each `label` wraps a disabled checkbox, and the completed step also carries `checked`.

**The count.** The author typed the progress line by hand, which fails. The style file wants the number derived from the items, so that it can't drift out of sync with them. The fix is to compute it from the list.

**The color.** One component rule in the draft sets its border with a literal hex value. This also fails, since components must take colors from tokens, the shared CSS variables. The house panel rule is the model:

```css
border: 1px solid var(--line);
```

Token-based rules let a single override point, whether brand colors or the dark-mode block, recolor the entire page correctly.

**The delivery.** The draft plans to publish the artifact and attach the same page as a downloadable .html file. The style file tells skills not to deliver a page twice, so the attachment is dropped and the published artifact remains: "One page, one deliverable."